An engineer at a video game studio wants an agent to run build scripts on studio-managed machines. The studio buys its AI services through Google Cloud, and she needs to know whether the setup is possible there.

It is. Self-hosted sandboxes for Claude Managed Agents let tools execute in an environment you operate. The feature is in beta, under the beta header `managed-agents-2026-04-01`, on three platforms:

- Claude API
- Claude Platform on AWS
- Claude Models on Google Cloud (Anthropic managed)

Her platform carries a condition that affects the schedule. On Claude Models on Google Cloud (Anthropic managed), you write your own worker, the process that claims work for your environment. That worker calls the Environments Work endpoints. She should therefore budget engineering time for building it. The worker there authenticates with the cloud platform's credentials instead of the environment service key.